**Q: Looking through a `/math-proof:siege` run folder, I noticed a late round where q1, q2 and q3 are the exact same file. Is that a bug?**

No, the copies are intended. Under the Closing rule, used in escalated rounds from ESC_ROUND on, the judge writes one task asking for a complete proof of the missing statement (the step the proof still lacks) or a counterexample. It saves that task as the round's query q1 and copies it byte for byte with `cp` to q2 and q3. All three are attempt queries that name the missing statement as their open question, with this first line:

```
kind: attempt
```

The skill's stated reasoning is that independent attempts at one well-posed statement are worth more at this stage than one attempt each at three statements.